# Code Review: A Python Loop over `GET /v1/compliance/groups`

A pull request adds this Python function, written with the `requests` library, to collect groups from the Claude API's List Compliance Groups endpoint:

```python
def all_groups(headers):
    url = "https://api.anthropic.com/v1/compliance/groups"
    body = requests.get(url, headers=headers, params={"limit": 5000}).json()
    token = base64.b64decode(body["next_page"]).decode()
    more = requests.get(url, headers=headers, params={"page": token}).json()
    return body["data"] + more["data"]
```

**The limit is out of range.** The largest value that `limit` accepts is 1000 and the smallest is 1. Use 1000 or less, or drop the parameter and take the default of 500.

**The token is being decoded.** The value in `next_page` is an opaque pagination token, meaning that a client should neither parse nor interpret it. Its format may change without notice. Pass it unchanged as the `page` query parameter.

**A null token is not handled.** The response has three top-level fields: the `data` array of groups, the boolean `has_more`, and `next_page`, which may be a string or null. The decode call breaks on null.

**Two pages are assumed.** The number of requests should follow `has_more`, which reports whether records exist beyond the current result set.

The suggested replacement addresses all four comments:

```python
def all_groups(headers):
    url = "https://api.anthropic.com/v1/compliance/groups"
    params, groups = {"limit": 1000}, []
    while True:
        body = requests.get(url, headers=headers, params=params).json()
        groups.extend(body["data"])
        if not body["has_more"]:
            return groups
        params["page"] = body["next_page"]
```